Two strings are available to a developer who is hand-writing a cURL body for Claude on Google's Agent Platform and has to declare a version. One is `vertex-2023-10-16`, and the other is API version `2026-10-21`. Either can be used. The body field that holds the choice on Claude Models on Google Cloud (Google managed) is `anthropic_version`, and on this offering a cURL request passes it in the body, not among the headers.